The Early Reachability Audit in Anthropic's Claude Security plugin recovers a target's implemented protocol state machine from its code, not from documentation. Claude identifies the state variables, the dispatch structure and the guards that consult state, then records the states, the transitions and which handlers run in which states. State is often implicit, spread over scattered variables instead of an enum, and in that case Claude lists the variables and their write sites and does not invent a clean automaton.